**Q: If a peer only has two or three quarters of forward estimates, the S&P Global earnings preview skill annualizes them to get a forward P/E, doesn't it?**

It does not. In the `earnings-preview-single` skill from the S&P Global plugin in Anthropic's financial-services repository, a peer with fewer than 4 forward quarters available has its NTM P/E (next-twelve-months price-to-earnings) marked "n/a".

When the data is complete, NTM P/E is the latest price divided by NTM EPS. NTM EPS is the sum of the next 4 quarterly consensus mean earnings-per-share estimates from `consensus-eps.csv`, found by adding all 4 quarters' `consensus_mean_eps` values for each ticker. The skill also has Claude note in the report's appendix which 4 quarters were summed.